**Picking a 1M-context variant by name**

To move a Claude Code session onto the 1 million token version of Sonnet 4.6 or Opus 4.6, where your plan gives access, run `/model` with the full model name plus a short marker at the end. An alias such as `opus` accepts the marker too, in which case it attaches to the model that the alias currently stands for. That marker is `[1m]`.

```text
# Full model names
/model claude-sonnet-4-6[1m]
/model claude-opus-4-6[1m]

# Alias
/model opus[1m]
```